Several conditions must hold before a caller can use one of the IAM roles on your customer-owned storage bucket in Amazon S3, under the Enterprise Frontier Safeguards beta. The caller has to belong to Anthropic's AWS organization, present your external ID, and carry a source identity from that role's permitted set. It must itself be a role in account `804820989669`, which is Anthropic's AWS account. The trusted callers there have names beginning with `anthropic-storage-broker-`, or with `anthropic-review-broker-` in the case of the review role.